**I'm new to this and deciding whether to read Anthropic's financial services guide to building autonomous AI agents. Is it only about use cases, or does it get into how to build and staff a project too?**

It covers both. The guide lists four things that readers will learn. The first is how financial services organizations use autonomous AI agents for fraud detection, customer service and more. The second is a set of step-by-step blueprints for building agents with Claude, Anthropic's family of models, in Amazon Bedrock, so that the agents work within an institution's existing systems. Planning comes third, with realistic timelines and team structures that Anthropic says are based on what actually works. Finally, the guide includes stories from Verisk and NBIM, presented as showing real results.